At a manufacturing firm, outbound traffic leaves through a forward proxy. A network engineer notices that the Claude apps gateway still tries to reach the identity provider (IdP) directly.

That is the default: the gateway's discovery, JWKS, token and userinfo requests go direct to the IdP. On v2.1.227 or later, two settings route them through the proxy. The first goes in `gateway.yaml`:

```yaml
oidc:
  use_proxy: true
```

The second is `HTTPS_PROXY` or `HTTP_PROXY` in the gateway's environment, set to an `http://` proxy URL. The proxy must then allow `CONNECT` to the IP addresses of the issuer and of every host that the discovery document names.

His existing protections carry over. The `ca_cert_pem` setting, which holds the CA certificate trusted for IdP requests, and the gateway's SSRF guard both apply on the proxied path as well.